**Q: I assumed that `recording-change` also delivers the ask, accept and decline steps for individual recording consent in the Zoom Video SDK for Web. Is that so?**

It isn't. `recording-change` covers the cloud recording state and passes only a `RecordingStatus`. Individual recording consent has its own event, `individual-recording-change`:

```typescript
client.on('individual-recording-change', (payload: {
  state: RecordingStatus | 'Ask' | 'Accept' | 'Decline';
  userId?: number;
}) => {});
```

Here `state` can be a `RecordingStatus` (`Recording`, `Paused` or `Stopped`) or one of the strings `'Ask'`, `'Accept'` and `'Decline'`. The `userId` field is optional, so a handler should allow for it to be missing. This shape is given in the events reference of the Zoom plugin, a partner-built Claude plugin in the anthropics/knowledge-work-plugins repository.